# How the self-hosted Agent Proxy finds its Google Cloud identity

Claude Code's self-hosted Agent Proxy adds credentials to sessions' requests according to entries in its secrets file. Two uses of that file call for a Google Cloud identity: reading values from Google Cloud Secret Manager, and adding Google Cloud tokens to sessions' requests. A proxy that does neither needs no such identity.

The identity should be a service account and never a person's sign-in. The proxy locates it in the same way as Google Cloud's Application Default Credentials.

**Inside Google Cloud.** With `GOOGLE_APPLICATION_CREDENTIALS` unset, a proxy on a Google Cloud VM uses the service account attached to that VM. A proxy in GKE uses its Kubernetes service account's identity through Workload Identity. Both come from the metadata server. GKE operators should configure Workload Identity for the proxy's Kubernetes service account, since a proxy without it can end up using the node's service account.

**From a file.** Setting `GOOGLE_APPLICATION_CREDENTIALS` to the path of a credential file supplies the identity from that file, which suits a machine outside Google Cloud. A bad file doesn't stop the proxy from starting, so a test request is the way to confirm that the file works.

**Network paths.** The proxy makes these connections:

| Destination | Protocol |
|---|---|
| Metadata server | Plain HTTP |
| `secretmanager.googleapis.com` | HTTPS |
| Token hosts named in the credential file, such as `oauth2.googleapis.com`, `sts.googleapis.com`, and `iamcredentials.googleapis.com` | HTTPS |

Private Google Access carries these calls.